Out of habit, an operations engineer at a film post-production studio exports three variables on every workload that goes out through the studio's forward proxy: `HTTP_PROXY`, `HTTPS_PROXY` and a long `NO_PROXY` list of internal hosts. He starts doing the same for the stack that will connect Claude to the render-queue tools.

A Claude Enterprise MCP tunnel needs just one of them. The stack's setup component and its tunnel client both read the forward proxy's address from `HTTPS_PROXY`. Despite the variable's name, the address begins with `http://`, for example `http://proxy.example.corp:3128`.

`HTTP_PROXY` should not be set. `NO_PROXY` is unnecessary, since the only traffic that uses the forward proxy is the stack's connections to Anthropic. The internal MCP servers need no exclusion list. On a network without a forward proxy, none of this configuration applies.